Claude Haiku 3, identified in Claude API requests as `claude-3-haiku-20240307`, had its deprecation announced on February 19, 2026. The announcement scheduled the model's retirement for April 20, 2026. Anthropic named Claude Haiku 4.5 as the recommended model to migrate to for applications that were still calling Claude Haiku 3.